# Upgrade checklist: `Agent` tool changes that affect Python Agent SDK code

Claude Code's built-in `Agent` tool starts a new agent to work through a complex, multi-step task on its own. Check these points in any Python Agent SDK application that watches or depends on its calls.

**1. Expect both names.** The tool is called `Agent`, and `Task` was its earlier name. `Task` continues to work as an alias as long as the tool is available to the session. Code that scans the `tools` list of the init `SystemMessage` should look for `Task`, because that list keeps the old name for backward compatibility.

**2. Stop relying on `mode` and `team_name`.** Both inputs are deprecated, and Claude Code ignores them. The permission mode of a subagent follows the subagent inheritance rules, whatever `mode` says.

**3. Review who waits for whom.** When Claude omits `run_in_background`, the default depends on the caller:

| Caller | Default |
| :- | :- |
| Main agent | The new agent runs in the background, and the result has `status: "async_launched"` |
| Subagent | The caller waits for the new agent |
| Subagent, when the new agent's definition sets `background` to `True` | The new agent runs in the background |

**4. Note whether the upgrade crosses v0.2.169.** Before that Python SDK release, an agent started by a subagent went to the background by default, just like one started by the main agent. v0.2.169 was the first to bundle Claude Code v2.1.302 or later. If a nested agent should still run in the background after upgrading, set `background` to `True` in its definition.